**Finding out whether the database step or the server broke**

A developer runs a recipe-planning assistant on self-hosted Claude Managed Agents with Docker Compose. After a restart the assistant is unreachable, and she cannot tell whether the failure came while the database was being prepared or later.

Two logs separate those phases. The migration log records the migration, which is the database schema change that runs before the servers start. The server log records what happens after that. A problem with the schema change shows up in the first, and a problem that arose afterward shows up in the second.

On Docker Compose, one command prints both. She runs it in the Compose directory, the one that holds `docker-compose.yml`:

```bash
docker compose logs migrate cma-server
```